A developer of a math homework helper wants Claude to reason at length before answering, and sets the reasoning allowance to the same number as the response limit. The Claude API rejects the request with HTTP 400.

The feature is extended thinking, where `budget_tokens` sets the thinking budget. It must be strictly less than `max_tokens`, and an equal or larger value returns a 400 validation error. These fields satisfy the rule:

```json
{
  "max_tokens": 4000,
  "thinking": {"type": "enabled", "budget_tokens": 2000}
}
```

This form works only on models that still accept it. On Claude Opus 5.6, Claude Sonnet 5.6, Claude Opus 5.5, Claude Opus 5, Fable 5/5.1/5.2, Opus 4.8 and Opus 4.7, `thinking: {type: "enabled", budget_tokens: N}` is removed and returns a 400. Those models use `thinking: {type: "adaptive"}` instead.